**`search_result` + HIPAA: eligible, not eligible, or partial?**

*One word is fine.*

Eligible. The search results feature on Claude Platform, meaning the `search_result` content blocks that give Claude citable passages from your own documents, is eligible for HIPAA readiness. The one-word answer needs a scope, though: the applicable endpoint is `/v1/messages` with a `search_results` source, and no other endpoint is listed for it.

Keep this status separate from the zero data retention status, which is listed next to it. Zero data retention is also Eligible, but it carries a note that restrictions apply to Covered Models. The HIPAA entry is simply Eligible, and both statuses share the same applicable endpoint.